**Ping check and cluster DNS exclusion: two tasks after choosing `closed`**

The ping check and the cluster DNS exclusion address two network leaks in self-hosted Claude Managed Agents on Kubernetes. Complete both before agents do real work in sandboxes that use `egress.mode: closed`. The first finds out whether your network plugin lets pings bypass network policies, a leak that can exist whichever `egress.mode` you set. The second applies in `closed` and `gateway` modes: any network policy that gives all pods cluster DNS must exclude pods labeled `anthropic.com/role: sandbox`, because sandbox code can otherwise send data out in lookups.